**`toolPolicy` on plugin servers run by Claude Code**

`toolPolicy`, the tool approval setting for MCP servers in Claude Desktop on 3P (third-party), works differently for the plugin servers that Claude Code runs. On those servers, `allow` counts only when it comes from a `policy-only` entry in `managedMcpServers` or from `orgPluginSettings`. Claude Code managed settings usually win unless `parentSettingsBehavior: merge` is set. No value stops hooks on those servers, and none stops hooks to SSH hosts.